A museum's IT coordinator turned off the restriction on outside accounts yesterday, yet a volunteer at the front-desk computer is still locked out of Claude Desktop. The volunteer is signed in with a personal account, and relaunching the app changes nothing.

A device where a blocked account is signed in doesn't get changes made in the Enterprise Admin Console to the **Block other accounts after a member signs in** switch or the **Allowed organizations** list. The fix depends on the person. Someone with an account in the museum's organization should log out and sign in to that organization, which lets the device receive the change. A person with no account in the organization should sign out, quit Claude Desktop, and delete `saved-org-lock.json` from the application data directory. After that deletion, the block returns if a user signs in to the organization there while the switch is on.